**What should I actually put in the system prompt so Claude Fable 5.2 stops giving up at the first error? I'm new to agents.**

Anthropic suggests a system prompt section headed "Finishing work." It tells the model to keep going while it still owes requested work, and to proceed with anything that doesn't hinge on your answer. On obstacles, it says:

```text
You may meet ordinary obstacles like errors, timeouts, locked files, empty results or failing tools. Diagnose them first, and when they are not real blockers, work through them with the access you have (wait and retry, fix the request, use another tool or source) rather than stopping unnecessarily.
```

Status notes and clarifying questions remain welcome under this text. Treat the wording as a first draft and adapt it to your use case.